One field came back as `null`. The developer of a brewery's batch-log summarizer was inspecting an Azure vault meant to hold the company's own key for Claude, and now wonders whether an empty value is acceptable:

```bash
az keyvault show --name <your-vault-name> \
  --query "{rbac:properties.enableRbacAuthorization, purge:properties.enablePurgeProtection}"
```

It isn't. A vault that holds a customer-managed encryption key (CMEK) for Claude has to report `true` for both fields: `rbac`, which is RBAC authorization, and `purge`, which is purge protection. A `purge` value of `false` or `null` means that purge protection has to be turned on before the setup goes any further.

The change is permanent, because purge protection can't be turned off again once it is on. The developer should know that about this vault before switching the setting on and creating the key.